**Upgrading, pinning or rolling back an artifact's runtime**

Each hosted artifact page runs against a runtime version, and republishing leaves that version unchanged unless the input says otherwise. Moving the page to the newest runtime takes the value `"latest"`; holding it at one version, or returning to an earlier one, takes that specific version. The field for these values is `contract`, part of the TypeScript Agent SDK's `Artifact` tool input from v0.3.235 onward.

```json
{ "file_path": "app.html", "url": "<existing artifact URL>", "contract": "latest" }
```

Agent SDK sessions keep `Artifact` off by default, and API-key authentication does not satisfy the conditions for publishing.